**`list`, `retrieve`, `archive` and `delete` under `ant beta:sessions`**

`ant beta:sessions list` prints Claude Managed Agents sessions, and `retrieve`, `archive` and `delete` each act on one session named by `--session-id`. Listing is paginated. These operations, along with updating a session, count as ops/inspection calls, usually typed in a terminal rather than written into application code. Archiving is irreversible and leaves the session read-only, while deleting is permanent.

```sh
ant beta:sessions list --transform '{id,title,status,created_at}' --format jsonl
ant beta:sessions retrieve --session-id "$SID"
ant beta:sessions archive  --session-id "$SID"
ant beta:sessions delete   --session-id "$SID"
```